Bulk reading on one side, and planning, checking and synthesis on the other: this is how labor is divided when a Claude Managed Agents (beta) multiagent session mixes model sizes. The small model, such as Claude Haiku 5.5 or Claude Sonnet 5.6, goes through the pages and files and sends back a report. The large model decides what to ask, examines those reports and writes the combined result. The reading agent is called the worker, and the agent on the large model is the coordinator.